# Review notes: a team runbook for Claude Code errors

A teammate drafted the runbook below, and the review comments follow it.

```text
1. "Programs started in a Claude app session can't use the app's sign-in"
   -> sign in to the app again
2. "The refresh token in CLAUDE_CODE_OAUTH_REFRESH_TOKEN was used for this attempt"
   -> rerun with the same value
3. "Couldn't finish logging out."
   -> ignore
4. "wasn’t run on your computer" (Remote Control)
   -> run /login
5. Cloud gateway messages
   -> TODO
```

**Entry 1.** The fix happens in a terminal, not in the app. Replace the action with `claude auth login`, and state that it must run on the machine where the `claude` command ran.

**Entry 2.** Reusing the value is wrong. Claude Code prints a refusal above this message, and that refusal has to be fixed first. Afterward, set the `CLAUDE_CODE_OAUTH_REFRESH_TOKEN` environment variable to a new token.

**Entry 3.** This message needs action. The user deletes or empties the credentials file as the message instructs, then revokes the login if the message supplies a link.

**Entry 4.** A hard-coded `/login` does not belong here. In a Remote Control session, a message with this phrase names its own fix, so the entry should tell the reader to follow it. Add the plural form, `weren’t run on your computer`.

**Entry 5.** List the Cloud gateway sign-in errors so that people can search for them:

- `Administrator policy requires a Cloud gateway sign-in on this machine`
- `Not signed in to the Cloud gateway — run /login.`
- `Managed settings on this machine configure a Cloud gateway sign-in; run interactive /login to authenticate.`

Keep the word "interactive" in the last one exactly as Claude Code prints it.